Managed Agents is not supported by batch processing on Claude Platform. Batch processing is the submission of multiple requests together for asynchronous handling, and the Message Batches API implements it for Messages API requests, with all Claude models. Its API support marks Managed Agents as not available, so the `/v1/messages/batches` endpoint is a tool for Messages requests and not for Managed Agents workloads.